A nurse educator is rewriting a training module on wound care and wants to look up published medical studies while she works with Claude. She wonders whether anything in the Claude marketplace is built for searching that kind of literature.

The PubMed plugin is the one that matches her need. Its marketplace listing describes it as a "PubMed MCP server for searching biomedical literature and research articles." The description names the job plainly: the plugin is an MCP server, and its purpose is to search biomedical literature and research articles.

To get it, she opens the PubMed plugin's page at claude.com/marketplace/plugins/pubmed and selects "Add to Claude", which opens in a new tab.